**How to lay out a DCF workbook under the dcf-model skill**

The dcf-model skill, from Anthropic's financial-services GitHub repository, gives Claude rules for building discounted cash flow (DCF) models in Excel. These steps gather its guidance on structure and documentation.

**1. Give each scenario its own block.** Create separate blocks for the Bear, Base and Bull cases, and run the assumptions horizontally across the projection years inside each one. The skill marks this alternative as wrong:

```csv
Assumption,Bear,Base,Bull
Revenue Growth FY1,10%,13%,16%
Revenue Growth FY2,9%,12%,15%
```

With one row per assumption and a column per scenario, a reviewer struggles to follow how a single scenario's assumptions evolve from year to year.

**2. Lock the row layout before writing any formula.** The skill traces bad row references to the order of work. Formulas get written, headers are inserted afterwards, and the references shift. Lines such as D&A (depreciation and amortization) or CapEx in the free cash flow section then point to the wrong assumption rows, and #REF! errors appear.

**3. Comment each hardcoded value as it is entered.** Planning to add comments later, writing "TODO: add source" or leaving blue input cells undocumented all break the rule. An uncommented model gives no way to verify where its data came from, fails the requirements of the xlsx skill that handles the spreadsheet operations, is not audit-ready and wastes time when it has to be fixed later. The comment format is "Source: [System/Document], [Date], [Reference], [URL if applicable]".

**4. Put borders around all major sections.** Without them nothing delineates one section from the next and the cells blend together. The skill considers such a model difficult to navigate and not client-ready.